Performance, reliability at scale and a strategic partnership were the three reasons a customer service platform gave for picking its AI model. In the company's own evaluations, Anthropic's Claude models consistently beat other models, and they showed enterprise-grade reliability globally as its agent Fin handled millions of support queries a day. The decision followed an analysis of millions of real customer conversations. That company is Intercom, whose VP of AI, Fergal Reid, said in Anthropic's case study that it switched because Claude models are the best at giving its customers high-quality answers at scale.